An application that schedules its tool result by the timestamp it finds on a paused response can miss the call entirely. With programmatic tool calling on the Claude API (code execution tool `code_execution_20260120` or later, on supported models like Claude Sonnet 5.6), the script that Claude wrote stops waiting after roughly 4 minutes. The timestamp lies beyond that timeout, which makes it the wrong value to use as a reply deadline. The field is `expires_at`.